**`tools=[browser, desktop]` in the SDK tool runner**

`tools=[browser, desktop]` (TypeScript: `tools: [browser, desktop]`) gives the SDK tool runner, which runs the agentic loop, both of Claude's beta toolsets in a single request. A prompt such as "Copy the heading on example.com into the open text editor." can then be handled across the webpage and the desktop application. Below, `MyBrowser` and `MyDesktop` are your own driver classes. The browser is built with a URL policy, which the SDK calls before each `navigate` to a URL, and the desktop is built with a `confirm` callable that approves or refuses each call.

```typescript
const browser = new MyBrowser(backend, { urlPolicy });
const desktop = new MyDesktop(display, { confirm });
```